**Subject pattern** is a setting on the **Client authentication** tab of a Linked billing (beta) app in the Claude Console. It is compared with the `sub` claim of tokens from the app's identity provider. As an alternative, a developer can define claim conditions under **Advanced match options**. Either way, Anthropic's authorization server, `auth.claude.com`, takes any token from that provider that satisfies the settings, so they should be as restrictive as the back end can tolerate.